`reply_mode`, the setting for how Claude takes part in a Claude Tag Slack channel, can be null on a channel. Null means that the channel stores no reply mode yet. Claude then follows the reply mode chosen in Slack, if one was chosen, and otherwise uses `automatic`. A stored reply mode can be changed but never cleared. The `anthropic_beta_claude_tag_slack_channel` data source in the Anthropic Terraform provider (public beta) returns the value under `settings`.

```hcl
output "no_stored_reply_mode" {
  value = data.anthropic_beta_claude_tag_slack_channel.example.settings.reply_mode == null
}
```